A veterinary clinic's appointment chatbot is about to launch in a second country, and its developer wants to serve it from a different Google Cloud region. The chatbot calls Claude through Claude Models on Google Cloud (Google managed), the offering that Google operates as part of Google Cloud's Agent Platform. So far she has sent test requests to each region by hand to see whether her model answers, and she has no idea when that model will be retired.

Google Cloud's "Anthropic Claude models on Agent Platform" page answers both questions: https://docs.cloud.google.com/gemini-enterprise-agent-platform/models/partner-models/claude. It lists which Claude models each region offers, along with their retirement dates. She can confirm her model there before passing a region to the Python SDK's client:

```python
from anthropic import AnthropicVertex

project_id = "MY_PROJECT_ID"
region = "global"

client = AnthropicVertex(project_id=project_id, region=region)
```

This example uses the global endpoint, and `MY_PROJECT_ID` stands for her project ID.